**No need to send "please continue"**

A wedding-speech writer keeps each customer's chat on the Claude SDK's thread helper, the SDK's helper for message threads. When a speech stops partway, the developer's workaround appends a user message saying "please continue", which clutters the conversation.

With Resumable Messages (beta, header `resumption-2026-10-08`), a paused turn continues through a resumption token instead. On the thread helper there are two ways to resume by hand:

1. Create a new tool runner on the same thread.
2. Send a request with no messages.

In both cases the thread helper sends the token, so the developer's code doesn't attach it and doesn't add a filler message. Every request of the thread needs both the `message-threads-2026-08-12` and `resumption-2026-10-08` beta headers. If the SDK's automatic resuming is in use, the thread helper resumes the turn without either step.